Half the tables at a property rental platform have no descriptions and the rest describe last year's schema. The data team manager has no spare hours and asks how much of the fix can be handed to AI.

According to Anthropic's data team, in "How Anthropic enables self-service data analytics with Claude" (June 3, 2026), poor or stale documentation is the common failure pattern across all four sources of truth that analytics agents consult: the semantic layer, lineage, the query corpus and business context. The team finds Claude exceptionally useful for closing that gap by drafting column descriptions, proposing metric docs from query patterns and flagging undocumented models in CI. Curation and ownership, however, are managed by humans.